An inherited ferry-timetable assistant has three services pinned to Claude Opus 4.6, Claude Opus 4.5 and Claude Sonnet 4.6. The new maintainer wants to dial token spending up or down in each, and dreads checking three models against every cloud.

The effort parameter is the dial, and one check covers all three models, because their cloud availability for effort is identical. They are absent from two lists: the Messages API on Amazon Bedrock, and Microsoft Foundry (hosted on Azure). They are present in all the others: Amazon Bedrock Managed Agents, Amazon Bedrock (bedrock-runtime), Claude Platform on AWS, both Claude Models on Google Cloud offerings and Microsoft Foundry (hosted on Anthropic).

Messages API requests set `output_config.effort`, and Managed Agents set `effort` on the agent's model object or in a session's model override. Claude Opus 4.5 is deprecated on Anthropic-operated platforms, while partner-operated platforms set their own retirement schedules.